**Q: Finance wants Claude usage broken down by person and team. We run Claude Desktop against our own cloud provider. Where does that report come from?**

On Claude Desktop on 3P (the third-party provider deployment), the answer depends partly on your provider, because cost attribution tools differ from one provider to the next. How users authenticate matters too: per-user sign-in gives each person an identity at the provider, and shared keys don't.

The Enterprise Admin Console, the web-based place to manage settings, also has usage analytics. That feature is optional and off by default, so an admin has to turn it on.